A support engineer at a booking company triages failures between clients and servers. Some calls fail because the server lacks a feature, others because the client lacks one, and her notes lump both under "not supported", so she never knows which team to contact.

The error code identifies the side. The Model Context Protocol (MCP) specification version 2026-07-28 uses separate errors for the two gaps, where a capability is a feature that one party announces it supports. If a client invokes a method gated behind a server capability that the server did not advertise, the result is `MethodNotFoundError`, code -32601. If a request needs a client capability that the client did not declare, the result is `MissingRequiredClientCapabilityError`, code -32021. A -32021 points her to the client's declared capabilities. A -32601 points to the server's methods, and it can also mean a genuinely unknown method name.